`web_search` and `web_fetch` in Claude Managed Agents share the `allowed_domains` and `blocked_domains` vocabulary with the Messages API web search and web fetch server tools. The Managed Agents versions cap each list at 64 entries, accept no path on `web_fetch` domains, and lack `max_uses`, `citations` and `cache_control`. Settings that the Messages API takes per request are defined once on the agent:

```json
{
  "type": "agent_toolset_20260401",
  "configs": [
    {
      "type": "web_fetch",
      "name": "web_fetch",
      "enabled": true,
      "allowed_domains": ["docs.example.com"]
    }
  ]
}
```